**Q: If I search with the Arca Life Sciences plugin in Claude and find nothing, I shouldn't conclude the record doesn't exist anywhere, right? My understanding is it isn't a full copy of every database.**

That understanding is correct. The marketplace listing for Arca Life Sciences (Arca FDA, Trials & PubMed) describes it as a "Read-only search of records Arca mirrors, not complete coverage of every database." A search reaches the copies Arca holds, so an empty result does not prove that the original database lacks the record. Two other limits affect results. Filters vary by source, so a filter available for one dataset may not be available for another. And where metadata is missing, the plugin reports that it is missing.